No special model is needed to see a tool's input arrive as Claude writes it. The behavior is available on every model, including `claude-haiku-4-5-20251001`, `claude-sonnet-5-6` and `claude-fable-5-2`. The switch is a field in the definition of each user-defined tool, combined with streaming on the request:

```json
{
  "name": "get_weather",
  "description": "Get current weather for a city",
  "eager_input_streaming": true,
  "input_schema": {
    "type": "object",
    "properties": {"city": {"type": "string"}},
    "required": ["city"]
  }
}
```

Since the API skips buffering and validation for that tool, the client has to handle partial or invalid JSON. This Claude API feature is fine-grained tool streaming.